**A reminder bot that nags the wrong people**

At a retail chain's head office, a chat bot reminds staff to finish their Claude courses. It has no idea who is already done, so it pings everyone weekly, and people have started muting it.

The Admin API can supply the missing data. On December 21, 2026, it gained an endpoint for reading Claude Academy enrollments: which members took which Claude Academy courses and who completed them. With that, the bot can skip finishers and message only those who took a course without completing it.

The call takes an Enterprise Admin API key with the `read:academy` scope, so the developer needs such a key for the bot. Two limits decide eligibility: the endpoint is for Claude Enterprise organizations, and it isn't available to organizations with HIPAA readiness enabled.